**One of our C# services is still on a Claude model from before 4.6. How do I turn on thinking there, and are there limits on the number I give it?**

Older Claude models, those before 4.6, use a fixed thinking budget in tokens. In the Anthropic C# SDK, assign `ThinkingConfigEnabled` to the `Thinking` property of `MessageCreateParams`. The budget has two limits: its minimum is 1024, and it must be less than `MaxTokens`. These two property settings satisfy both:

```csharp
MaxTokens = 16000,
Thinking = new ThinkingConfigEnabled { BudgetTokens = 1024 },
```

A budget equal to `MaxTokens` breaks the second rule. When the service moves to a Claude 4.6+ model, the recommended mode becomes adaptive thinking with `ThinkingConfigAdaptive`.